Claude Sonnet 5.6 scores from 95.0% (Yoruba) to 99.2% (Spanish) of its English score on Global-MMLU, across the 14 non-English languages that Anthropic reports. Claude Haiku 5.5 has a range from 87.0% in Yoruba to 98.1%, a top figure shared by Spanish and Brazilian Portuguese. Global-MMLU extends the MMLU test set to 42 languages, and these zero-shot scores were produced with adaptive thinking at the `max` effort level.